Scraping one address per machine is all Oskar wants. He runs Claude Code cloud sessions on an agency's build hosts and would like each session's counters to appear next to the host process's own numbers.

A Claude Code self-hosted runner (public beta, Team and Enterprise plans) can do this when `--capacity` is above one. The runner executes each session in a child process, and two settings pass the child's metrics through. `OTEL_METRICS_EXPORTER=prometheus` goes on the runner host. `CLAUDE_CODE_ENABLE_TELEMETRY=1` goes in the session's environment, for example from the wrapper script or from the runner's own environment, which sessions inherit.

Each child's counter and gauge instruments then show up on the runner's `/metrics` endpoint alongside the runner's series. Oskar should expect two omissions: histograms don't pass through, and a child metric whose name would collide with the runner's own prefix is dropped.